Cache breakpoints in Claude prompt caching are blocks marked with `cache_control`, and a request can define up to 4 of them. Using several serves three purposes. Sections that change at different frequencies can be cached separately, for example tools that rarely change and context that updates daily. The developer gains more control over exactly what gets cached. A growing conversation can also still get a hit when its breakpoint moves 20 or more blocks past the last cache write.